# Decision guide: skills, plugins, scheduled tasks, or connected tools?

Claude Code Desktop, the **Code** tab of the Claude desktop app, offers several ways to go beyond one-off prompts. Match your need to the feature.

**You repeat the same instructions and want to trigger them yourself.** Use a skill. Skills are reusable prompts that you invoke whenever you need them. A code review checklist and a set of deployment steps are typical examples.

**You want to see what is already available to invoke.** Type `/` in the prompt box, or click **+** and then **Slash commands**. Either route lists built-in commands, custom skills, and plugin skills for you to browse.

**You need capabilities that the app lacks so far.** Install a plugin. Plugins add skills, agents, MCP (Model Context Protocol) servers, and more.

**The work should happen regularly without you starting it.** Set up a scheduled task, which runs Claude automatically on a recurring basis. A code review each morning, a dependency audit each week, and a briefing drawn from your connected tools all fit this pattern.

**Your workflow lives partly in other services.** Connect external tools such as GitHub, Slack, and Linear.

The distinction people most often need is between the first and fourth options. A skill waits until you invoke it, while a scheduled task starts on its own recurring schedule. The last two options also combine, since a scheduled briefing can pull from the tools you have connected.